**What does `groups_claim` control?**

*Saw it in an issuer entry for self-hosted Claude Managed Agents. Can it be any claim?*

It chooses which token claim the server compares with your `roles` entries, the mappings from group to role. The choice becomes critical when your identity provider uses one `issuer_url` for all its customers, because those entries are then all that keeps outsiders out. Name a claim whose values only your own callers hold:

- For GitHub Actions, `repository_owner_id` is such a claim.
- For Google, use `sub`, since Google's tokens carry no groups.

Never match on `email` with these providers. A personal account can have a company address, so the address doesn't show that the caller is one of yours.